**Q: Baseline average on our eval is X. The cheaper Claude configuration scored a touch under X on its single run. Can I tell my manager it's on par?**

No. A score from one repeat that lands at or just under the baseline mean is not admissible evidence of parity in a Claude cost-reduction search. Such a reading is as likely to come from a configuration that sits below the baseline as from one that matches it. That reasoning is why one measured migration registered its quality floor (the score a model and effort combination has to clear) above the baseline mean. Set your own floor before the first round, for example at the baseline's best repeat, state why you chose it, and judge the cheaper configuration against that number.